`tunnel-ca`, the Kubernetes Secret that hands your certificate authority (CA) to the setup component under the "Your own CA" option, stays outside the Argo CD Application's manifests for a Claude Enterprise MCP tunnel. That way an Argo CD prune can't remove it. The setup token's Secret is excluded as well, for a different reason: the setup component runs before Argo CD applies the manifests.